The Attentive MCP server, which connects an Attentive account to Claude and other AI assistants, lists tools beyond those for campaigns and journeys. For segments, email, copy and links they include:

```
create_segment
delete_segment
create_email_template
get_email_template
get_email_branding_styles
get_creative
generate_copy
create_short_link
```

These names appear in the plugin's Claude marketplace listing, whose key features also cover segments, email design and copy generation.